**Three of us proofread the rubric and agreed on every line. Can we skip straight to the full eval run of our Claude app?**

Run a small pilot first. Agreement on the wording doesn't show how the grader will apply it, and a rubric that looks sensible in the abstract can turn out to reward the wrong thing. The only way to catch that is to look at what the grader actually does. Run it on a handful of cases, put each grade next to the output it was given for, and read the pairs. If a weak response earns a high score or a good one is marked down, you've found a flaw that proofreading the criteria would not have exposed.